# Questions and answers on matter confidentiality in the ip-legal plugin

These answers concern the matter-workspace skill in the ip-legal plugin, published in Anthropic's claude-for-legal repository. A matter is one client engagement, stored in its own folder under `matters/` and described in a `matter.md` file.

**Can a skill working on one matter read another matter's files?**
Not by default. The practice-level CLAUDE.md, which holds the practice profile, has a `Cross-matter context:` flag that is `off` unless changed. While it is off, the matter-workspace skill states that a skill in one matter never reads files in any other matter's folder. The skill presents this as the confidentiality guarantee for which the setting exists.

**What changes when the flag is `on`?**
Reading across folders becomes permitted, but only on the user's explicit request. The skill's example is a user asking to see every enforcement letter sent on a mark across matters.

**Does `on` mean that all matters load together?**
No. The default remains to load the active matter alone unless the user asks for a cross-matter view.

**What confidentiality levels can a matter have?**
The `matter.md` template offers three: standard, heightened and clean-team.

**Where is the reasoning for a stricter level written down?**
Under the template's last heading, "Notes on confidentiality". Its prompt reads:

```markdown
## Notes on confidentiality

[If heightened or clean-team, describe why. Who may see matter files. Whether cross-matter context is permissible even if globally on.]
```

A heightened or clean-team matter therefore records three things there: the reason for its level, the people allowed to see its files, and whether cross-matter context is acceptable for it when the practice-wide flag is on.